**CA upload rules for MCP tunnels**

A CA upload registers a certificate authority certificate with an MCP tunnel on Claude Platform (research preview). For a CA issued through your own PKI, the upload must be a single PEM-encoded certificate of up to 8 kB that is within its validity period. Three extensions are needed:

- `BasicConstraints` with `CA:TRUE`, marked critical
- `SubjectKeyIdentifier`
- `KeyUsage` that includes `keyCertSign`

Certificates generated by the setup component comply automatically.